The `settings` option of the Claude Agent SDK adds settings for one session. It sits on the options object passed to `query()`, which is `Options` in TypeScript and `ClaudeAgentOptions` in Python. Both languages accept either a path to a settings file or an inline JSON string as its value. TypeScript accepts a third form as well, a settings object. How these values combine with loaded settings files follows a precedence order.